CRED, the Indian fintech platform, used Claude Code, Anthropic's command line coding tool, in three ways. Developers relied on it across the end-to-end development lifecycle, from identifying incremental solutions to writing, testing and committing code in both new and existing projects. It broke complex problems into manageable steps while maintaining structured context through features like Claude.md. It also generated clear, structured documentation for existing codebases, making them easier to understand and maintain across teams.